A startup founder, Inés, lets an agent run overnight with limits on how long it loops and how much it spends. She needs to know how her program finds out when a limit is crossed.

In the Claude Agent SDK for Python, those limits are `max_turns` and `max_budget_usd` in `ClaudeAgentOptions`. Exceeding either ends the run with a terminal error result and a non-zero CLI exit. The SDK surfaces that result to the calling code as a raised `ResultError` carrying the result's subtype, `error_max_turns` or `error_max_budget_usd`.

```python
from claude_agent_sdk import ClaudeAgentOptions, ResultError, query

options = ClaudeAgentOptions(max_turns=20, max_budget_usd=0.25)
try:
    async for message in query(prompt=prompt, options=options):
        print(message)
except ResultError:
    print("run ended with an error result")
    raise
```

The budget stop happens once spend has already exceeded the limit, so a run can end over the cap. Failures with no terminal result raise a different exception type that this catch does not handle.